**Q: We're on Claude Platform on AWS. I assumed I'd still fetch flagged messages from api.anthropic.com, just with other credentials. Is that right?**

That assumption is wrong: the host differs too. On Claude Platform on AWS, Get Review Item (the beta Compliance API endpoint that returns a message Anthropic flagged for your organization to review) is called at a regional URL:

```
https://aws-external-anthropic.$AWS_REGION.api.aws/v1/compliance/review/items/$ITEM_ID
```

`$AWS_REGION` is your AWS region and `$ITEM_ID` is the item's ID, which for a message looks like `msg_...`. The path after the host, `/v1/compliance/review/items/{item_id}`, matches the direct Anthropic API. The AWS example signs the request with SigV4 and sends the `anthropic-version` and `anthropic-workspace-id` headers.